**Q: All the bulk user profile calls in the Zoom Contact Center API go to `/contact_center/users/batch`, don't they?**

Only batch creation does. The endpoint inventory in the Zoom plugin of Anthropic's knowledge-work-plugins repository puts batch update and batch delete on the plain users path:

```
POST   /contact_center/users/batch  (BatchCreateUsers)
PATCH  /contact_center/users        (BatchUpdateUsers)
DELETE /contact_center/users        (batchDeleteUsers)
```

The names in parentheses are operation IDs. POST `/contact_center/users/batch` batch creates user profiles, PATCH `/contact_center/users` batch updates them, and DELETE `/contact_center/users` batch deletes them. POST on `/contact_center/users` without `/batch` is a different operation, `createUser`, which creates one user's profile.